The Cyber Verification Program (CVP) makes all three tiers (Defense Access, Red Team Access, and Specialized Access) available on several cloud platforms, each with a linking step to finish before applying. Claude Platform on AWS requires linking your account. Claude Platform on Google Cloud and Google Cloud Agent Platform each require linking your project. On Microsoft Foundry, you deploy a Claude model first and then link your subscription.